A logistics company classifies shipping complaints with several pinned models, partly through the Claude API and partly through Amazon Bedrock. Its design notes call for low randomness, so before upgrading the developer wants a list of models where that control still works.

The controls are the sampling parameters `temperature`, `top_p` and `top_k`. On API version `2023-06-01`, the Claude 4.6 / 4.5 line accepts them: Opus 4.6, Sonnet 4.6, Haiku 4.5, and Opus 4.5 until its retirement on 2027-01-22. Older models that Amazon Bedrock and Google Cloud Vertex AI still serve accept them too. Each of those two platforms sets its own retirement schedule, so the Bedrock pins have to be checked against Bedrock's dates.

For calls on these models, the `anthropic` Python SDK 1.x carries the value as `extra_body={"temperature": 0.2}`. On API version `2026-10-21` the list does not apply, because every model's requests are rejected for these parameters.